**Q: My agent loop executes one click or keystroke per model response. If I change only the tool name to `computer_toolset_20260801`, am I done?**

No, that loop needs work too. With the `computer_toolset_20260801` toolset, Claude Sonnet 5.6 can send several actions within a single turn, so code written around one action per response has to be revised.

Moving from an earlier computer use tool version involves these changes:

1. Put the toolset in place of the old tool.
2. Delete the beta header that the old tool used.
3. Update the request and the agent loop for multi-action turns.

Check your headers for `fine-grained-tool-streaming-2025-05-14` as well, since it causes a 400 error alongside the toolset. Staying on the old tool isn't an option: Claude Sonnet 5.6 answers every earlier version with a 400 error.